**Did Spotify only start automating code changes with language models once Claude arrived?**

It started earlier than that, according to Niklas Gustavsson, Spotify's Chief Architect and VP of Engineering. In his Office Hours interview with Boris Cherny, he dated the first attempts to use large language models (LLMs) for automated code changes as "pre-Claude," in the "early GPT days." He called the beginning a real struggle. After a while Spotify worked out how to combine LLMs with judges and fit the pieces together, and the results became inspiring. Gustavsson was clear about their limits: those early results did not fix all of Spotify's problems, but they gave an insight into where things were heading.